**Worked Example: Reading eSentire's Workload Figures**

eSentire, a managed detection and response provider, runs autonomous threat investigations on its Atlas platform with Claude Opus 4.6. The eSentire case study on claude.com reports several workload numbers, and simple arithmetic shows how they relate.

**Step 1: From investigations to tool calls.** Atlas completed over 120,000 investigations across eSentire's full customer base in 12 months, with an average of 44 tool calls each. A tool call is one action by the agent, such as querying threat intelligence, analyzing identity activity, or correlating SIEM (security information and event management) and endpoint telemetry. Multiplying 120,000 by 44 gives 5,280,000, which fits the reported total of more than 5 million tool calls.

**Step 2: From tool calls to expert effort.** Each call averages roughly 5 minutes of analyst work. The case study puts the 12-month total at 468,000 hours of equivalent expert effort.

**Step 3: One investigation.** At 44 calls and roughly 5 minutes each, an average case corresponds to about 220 minutes of analyst work, a figure derived here by multiplication. The reported average duration of an agentic investigation was 6 minutes.

**Step 4: The outside reference point.** The case study sets that 6-minute average beside the global industry median attacker dwell time of 11 days. The two numbers measure different things: one is the length of an investigation, and the other is how long an attacker stays in an environment.

**Step 5: What the effort produced.** After deploying agentic investigations, eSentire detected 41% more confirmed attacks per customer, and its overall alert volume fell by 11%.